A person with a business idea and no GoDaddy account can still check which domains are available and look through services for starting a small business. They assemble a cart and pay for it on GoDaddy.com. This is the starting path described in the Claude marketplace listing for the GoDaddy plugin, which says plainly, "No account required."